**The `user.interrupt` event on Amazon Bedrock**

`user.interrupt` is an event in Managed Agents sessions on Amazon Bedrock (beta) that pauses agent execution and returns control to the user. Its optional `session_thread_id` field decides the scope. When the field is present, only the named thread is interrupted. When it is absent, the interrupt reaches every non-archived thread in a multiagent session, or the primary thread alone in a single-agent session.

```json
{
  "type": "user.interrupt",
  "id": "sevt_01ABCDEFGHJKLMNPQRSTUVWX",
  "sent_by": null,
  "session_thread_id": "sthr_01abcdefghijkmnopqrstuvw"
}
```